# Permission modes in the Claude mobile app

Every Claude Code session runs in a permission mode, and the modes available in the Claude app for iOS and Android depend on the kind of session. A cloud session runs on cloud infrastructure, Anthropic-managed by default. A Remote Control session runs on your own computer while the phone drives it.

| Session type | Modes offered in the app |
| :- | :- |
| Cloud session | Accept edits, Plan, Auto |
| Remote Control session | Manual, Accept edits, Plan, Auto |

Manual appears only for Remote Control. Bypass permissions is missing from both rows, since the app doesn't let you select it for either session type.

A mode can also be preselected by link. The address `https://claude.ai/code/new` opens the app's new-session page, and its `mode` parameter has two values. The value `plan` turns on Plan mode. The value `code` means different things for the two session types: Accept edits for a cloud session and Manual for a Remote Control session. Some Android accounts ignore `mode=code`.

Here is `plan` in use:

```text
https://claude.ai/code/new?repo=acme/web-gateway&mode=plan&q=Find%20why%20the%20deploy%20failed
```

The person who opens this link finds the repository `acme/web-gateway` chosen, Plan mode active, and "Find why the deploy failed" in the prompt box, waiting to be reviewed and sent.

Auto mode gets special treatment. Neither `mode` value selects it, and the app doesn't allow a link to give anyone access to it. That restriction reaches the link's `model` parameter, which names a model ID for the session: if the linked model supports Auto mode and the person's default model doesn't, the app disregards the linked model and uses the default.